**No `tool_removal` support on the model I use. The backend for my async `generate_report` tool is gone, and Claude just called it again. What do I return?**

Return a `failed` result that says the tool is no longer available, and do the same for any further call:

```json
{
  "type": "tool_result",
  "tool_use_id": "toolu_09",
  "content": "The generate_report tool is no longer available.",
  "status": "failed"
}
```

This is how you retire a tool on a model that lacks mid-conversation tool changes, the beta feature that provides `tool_removal` blocks. Keep the definition of `generate_report` in `tools` throughout. Once a call has been answered asynchronously on the Messages API (with `status: "running"`), a later request of that conversation without the definition returns a 400 error. The `content` of a `failed` result must be non-empty text, and the block can't also carry `is_error`.